Finance has asked a parking-app developer for one number: the saving if cheaper helpers take over part of the coding agent's work from Claude Opus 5.5.

Anthropic measured Claude Haiku 5.5 subagents under Claude Opus 5.5 on Claude Managed Agents, October 21 to 23, 2026, against Claude Opus 5.5 alone at `medium` effort. With a delegation prompt, cost fell 32% (95% interval 29% to 35%) and passes fell 4.2 percentage points (1.3 to 7.1). Without it, cost fell 30% (27% to 33%) and passes 3.3 points (0.8 to 5.8).

Those are list-price token costs with 5-minute prompt caching, each request priced on its own prompt length. They exclude session runtime and the evaluation's extra check on tool calls; counting that check lowers the prompted saving to 27% (25% to 30%). The developer should report roughly 30% along with the lost passes.